# How to apply for Enterprise Frontier Safeguards from a vendor's link

A company that uses Claude inside a software vendor's product may be asked by that vendor to apply for zero data retention or for Enterprise Frontier Safeguards (EFS), which is in beta. The vendor supplies a link to the Verification Portal, Anthropic's site for applying to programs.

**Before opening the link.** The link stays valid for about an hour. Collect the company's details first, and ask the vendor for a fresh link when you are ready to sit down and apply. One application serves the whole company. A company with more than one Claude organization picks the one that will apply before anyone opens the link.

**Steps**

1. Open the link and sign in to the company's organization. If the company has none, create one and select **Company or organization**.
2. Click **Link profile**. This links the organization to your user profile at the vendor.
3. Among the programs that the portal offers, open **Enterprise Frontier Safeguards** and begin the application.
4. Work through the prompts. If the form asks how you're applying, choose **From a platform's link**. The portal refers to vendors as platforms or partners.

When you link a cloud account along the way, the portal can ask whether the account is for internal use or customer use. Settle the answer beforehand, because changing it afterward can take a support request.

**After submitting.** The application's page should read **In review**. A message that the organization isn't eligible yet means something different: the portal didn't send the application, so Anthropic will issue no decision on it.